Flagging too few entries as privileged waives privilege and is described as a one-way door; flagging too many is a two-way door, since counsel corrects it in review. The instruction that follows from this reasoning is "Prefer the recoverable error." In practice, each timeline entry labeled `priv: flag` (privileged or uncertain) or `priv: review` (impossible to call) also gets `[SME VERIFY: privilege status]` inline, where counsel will see it. The reasoning and the marker both come from the `/chronology` skill of Anthropic's litigation-legal plugin (anthropics/claude-for-legal), which uses those labels under its B-mixed posture for mixed or unscreened documents.